**Pre-run checklist: bulk membership imports with the `ant` CLI and the Claude Admin API**

Work through this list before importing members and roles into a Claude Console organization from another system. Such imports consist of sensitive actions, the Admin API requests that need an `org:admin` access token by default.

- [ ] **You know what your token can do.** An access token obtained by signing in with the `ant` CLI can manage admins if you are an admin. Managing admins means inviting one, giving a member the admin role, or changing or removing one.
- [ ] **You are on a permitted address.** Where IP allowlisting is on, that token has to be used from an address on the list.
- [ ] **You have read the script's handling of admins.** A script that mirrors an identity provider or HR system can remove your admins or take away their admin role when it runs with a credential that manages admins.
- [ ] **`ANTHROPIC_API_KEY` is unset.** If both a key and a token are present, the `ant` CLI and the SDK send the key.
- [ ] **The script logs `error.details.error_code`.** That field holds the code for failed sensitive actions.

Two results deserve a plan in advance. A 403 with `api_key_sensitive_actions_disabled` shows that an API key went out, so send an access token and unset the variable. A 400 without any code, on a request concerning an admin, points back to the first two items, so confirm the credential and the address. If both qualify, your organization might not support managing admins through the API, and you should try the change in the Claude Console.